A biotech's data team wants Claude in their analysis channel on Slack to default to a different model than the rest of the workspace uses.

The `model` setting of the Claude Tag API (beta, Claude Enterprise organizations only) is the default model for both new and running sessions. It takes either a model ID or a model line such as `opus`, of at most 128 characters, and the organization must be able to use that model with Claude Tag. The developer sends this with Update Slack Channel:

```json
{"settings": {"model": "opus"}}
```

Among the channel, its workspace and the organization's Slack defaults, the nearest level's value applies, so the channel's choice takes priority over the workspace's. If no level sets `model`, the value is `null`, which means that the product's default model is used.